**Why a tool call contains values the user never gave**

*I assumed marking `location` as required meant Claude would wait for the user to supply it. A user typed "What's the weather?" and my `get_weather` tool got New York. How?*

A required parameter doesn't stop Claude from guessing. In the Claude API, Claude, and the Claude Sonnet family in particular, might fill in inputs nobody provided. The `tool_use` block, which carries the call to your application, can look like this:

```json
{
  "type": "tool_use",
  "id": "toolu_01A09q90qw90lq917835lq9",
  "name": "get_weather",
  "input": { "location": "New York, NY", "unit": "fahrenheit" }
}
```

Both the city and the unit were guessed. Don't count on the guess happening either: the behavior isn't guaranteed, especially with more ambiguous prompts and less capable models.